**Q: A rendered component in the email agent demo needs to fire an action. What goes over the socket?**

It sends `component_action` from client to server. That is the design in the UI State and Components Specification for the email agent demo in anthropics/claude-agent-sdk-demos, which is a proposal and not confirmation of shipped behavior. Besides `type`, the message has four fields: the component instance's ID, the action's ID, a parameters object with string keys and values of unknown type, and the session ID.

```typescript
{
  type: 'component_action',
  instanceId: string,
  actionId: string,
  params: Record<string, unknown>,
  sessionId: string
}
```

Of the three WebSocket messages that the design adds, this is the only one that travels from the client to the server.